Kwame, a platform engineer at a logistics firm, must work out how connections get opened, how messages are delimited and how access is granted when AI applications reach the firm's shipment service. He has been reading about tools and prompts and finds no answers there.

Those questions belong to the transport layer of the Model Context Protocol (MCP). This outer layer defines the communication mechanisms and channels through which MCP clients, which obtain context, and MCP servers, which provide it, exchange data. Its responsibilities include transport-specific connection establishment, message framing and authorization. Tools, resources and prompts sit in the inner data layer instead. Kwame should study the transport his server uses: stdio for local processes on the same machine, or Streamable HTTP for remote communication, which supports bearer tokens, API keys and custom headers.